Chloe runs events for a trade association and wants the sign-up options for its online seminars reviewed and adjusted at the account level. She asks the association's developer which calls handle that.

The developer finds them in the Accounts reference of the Zoom plugin, a partner-built Claude plugin in the anthropics/knowledge-work-plugins repository. The Zoom Accounts API exposes an account's webinar registration settings on one path with two methods:

```
GET   /accounts/{accountId}/settings/registration   accountSettingsRegistration
PATCH /accounts/{accountId}/settings/registration   accountSettingsRegistrationUpdate
```

`GET` reads the current webinar registration settings and `PATCH` updates them. The path is distinct from the general `/accounts/{accountId}/settings` endpoint, so the developer calls the `registration` path under `https://api.zoom.us/v2`, after checking each operation's exact scopes on its Zoom API Hub page.